A footnote on an investment banking slide has to show where the figures came from and carry any qualifying notes. One line for citations followed by one line for notes is the layout set by the pitch-deck skill, which fills PowerPoint pitch deck templates and ships in the Pitch Agent plugin of Anthropic's anthropics/financial-services repository. The pattern is `Sources: [Source 1] (Year), [Source 2] (Year).` and then `Notes: (1) [First note]; (2) [Second note].` The skill's own example reads:

```
Sources: Grand View Research (2024), Mordor Intelligence (2024), Markets and Markets (2023).
Notes: (1) Excludes hardware revenue; (2) Includes both B2B and B2C segments.
```